**Besides the regular Messages call, do token counting and Message Batches understand `thread`?**

Neither does. Message threads are a beta Claude API feature for `/v1/messages`, and the two others fail in different ways.

A token counting request that includes `thread` returns a 400 error. To count a thread's tokens, leave `thread` out and send the full conversation along with `system` and `tools`, even though your continue requests omit those two fields.

In Message Batches, the failure shows up per item: a request item that includes `thread` ends with an `invalid_request_error` in the batch results. Remove `thread` from any request that you reuse in a batch, and include the full conversation.